An advisor at a small wealth firm has just installed Anthropic's Claude for Financial Advisors plugin for Claude Cowork. Before connecting any systems, she wants to see how a finished client prep document ends: does it stop at the numbers, or does it help her run the meeting? The onboarding skill's reference file, `skills/onboarding/references/miller-demo.md`, answers that. It is a fictional sample of what the `/pre-meeting` skill produces, written about a made-up household, Jordan and Casey Miller. Its last three sections are "6. Proposed Agenda", "7. Talking Points & Anticipated Questions" and "8. Action Items Draft". Together they turn the earlier snapshot, portfolio review and planning topics into a meeting plan. Every name, figure and date in the file is illustrative, and nothing in it should ever be written to a connected tool.